Supersei CRM is a connector in the Claude marketplace on claude.com. It links Claude to Supersei, a sales CRM (customer relationship management system), so that a user can run the CRM from a conversation. The listing names seven areas that the connector covers: leads, calls, WhatsApp, meetings, campaigns, reports and workspace setup. Claude works in all of them with exactly the permissions of the user.